A data quality specialist spots a revenue figure in an AI-generated earnings preview and wants the unrounded number, along with the exact request that fetched it.

The `earnings-preview-single` skill in the S&P Global plugin (anthropics/financial-services) keeps both in `/tmp/earnings-preview/financials.csv`. Claude is told to append each financial line item to that file immediately after its call returns. Values go in raw, exactly as returned, with no rounding or converting yet. The columns are ticker, period, line_item, value and source, and the `source` column holds the exact MCP function call and its parameters. The skill's example looks like this:

```
ticker,period,line_item,value,source
D,Q4 2024,revenue,3941000000,get_financial_line_item_from_identifiers(identifier='D',line_item='revenue',period_type='quarterly')
```

The specialist can match a reported figure to its row and read off the call that produced it.